Students complain that a chemistry homework helper takes too long to finish a worked solution. Its developer has shortened the prompt, believes the helper is now quicker, and asks a colleague to prove it. Proof means timing the old and new setups on the same tasks in one run, and every one of those Claude API requests is billed. Latency work on the Claude API therefore has a step before the first timed run: the colleague works out the expected cost, states it, and gets the developer's approval. The request to make the helper faster permitted edits, but spending needs its own yes. If the developer never answers, nothing billed runs. If he declines the spend, the colleague carries on with estimates, and these give no seconds, since seconds come only from timing.